**Q: This would be my first open source contribution. What are the actual steps for getting a change into the Bedrock edition of Anthropic's Prompt Engineering Interactive Tutorial?**

The contributing guidelines for the Amazon Bedrock edition, in the anthropics/courses repository, give six steps:

1. Fork the repository.
2. Modify the source.
3. Ensure local tests pass.
4. Commit to your fork using clear commit messages.
5. Send the pull request, answering any default questions in the pull request interface.
6. Pay attention to any automated CI (continuous integration) failures reported in the pull request, and stay involved in the conversation.

Since you're new to this, note that the guidelines also link to GitHub's own help articles on forking a repository and creating a pull request.